**What's the command to quiet PR Steward on a single PR?**

Post this on the GitHub pull request as a top-level comment, with no other text in it:

```text
@claude steward mute
```

Write access to the repository is required. PR Steward, the agent that works on pull requests you open, responds by adding the `claude-pr-steward-muted` label. Adding that label yourself is another way to mute it. While muted, it continues working and skips most comments that only report progress.

To get the comments back on that pull request, either remove the `claude-pr-steward-muted` label or comment:

```text
@claude steward unmute
```